Between a passing test and launch day, the platform team at a music-lesson marketplace tidied up some IAM roles. Now the workspace won't save with the S3 bucket selected, though nobody reran any test.

Anthropic ran it for them. With Enterprise Frontier Safeguards (beta) customer-owned storage on Amazon S3, the **Test setup** checks are repeated the first time a bucket is selected for a workspace and saved. Any that fail appear in a Claude Console dialog. A refusal can have two explanations:

* Since the test passed, something was modified: a bucket setting, the bucket's KMS key, an IAM role, or an AWS organization policy.
* Another Anthropic organization has used part of this setup. If the roles have fixed names, such as `anthropic-efs-ingest`, its use of the AWS account counts too.

The role cleanup is this team's first suspect.